The key exists, Anthropic's service principal exists, and the developer of a chess-coaching app on Claude Platform now has to connect the two from a terminal. She is about to paste `8635ae1a-3e5d-44e8-a4ed-e0f614466f87` as the assignee because it is the identifier she remembers.

That value is the client ID of Anthropic's application. Granting access to a customer-managed encryption key (CMEK) in Azure Key Vault needs the service principal's `id` field instead, printed earlier by `az ad sp create`. If the service principal already existed, `az ad sp show --id 8635ae1a-3e5d-44e8-a4ed-e0f614466f87 --query id -o tsv` returns it.

She looks up the vault's ID, then assigns the role on the key:

```bash
VAULT_ID=$(az keyvault show --name <your-vault-name> --query id -o tsv)

az role assignment create \
  --role "Key Vault Crypto Service Encryption User" \
  --assignee-object-id <sp-object-id> \
  --assignee-principal-type ServicePrincipal \
  --scope "${VAULT_ID}/keys/<your-key-name>"
```

`<sp-object-id>` is where that `id` value goes.